Lengthy replies that users see can be a major share of Claude API spend. Three measures work together to shorten them. First, describe the expected output shape and include an example of it. Second, allow early exits through a stop-sequence sentinel, a marker that halts generation. Third, cap the response as a safety net in case the other two are not enough, using `max_tokens`.